A 5xx response from the Claude API normally leads the Anthropic C# SDK to try again, yet the response can say otherwise. The reverse is also possible, with a retry for a status that is not on the SDK's list. That list covers 408, 409, 429 and 5xx, alongside timeouts and connection errors. The override comes from a response header that holds either `true` or `false` and decides the retry in place of the status code. Its name is `x-should-retry`.